535 input tokens went to claude-fable-5 before it declined, but the top-level usage of the same Claude API response reports 412 input and 264 output tokens. In this server-side fallback (beta) example, the top-level figures match the attempt by claude-opus-4-8, the model that took over. The 535 shows up only in the list of attempts, where declining models get `message` entries followed by `fallback_message`, each with its own model name and input, output, cache read and cache creation token counts. Server tools give an attempt several entries. That list is `usage.iterations`.